The proxy for a brewery's batch-tracking agent dies a moment after launch, and its last words are `open /data/tls.key: permission denied`. The file exists, the path is right, and the developer can read it from their own account.

In an MCP tunnel stack on Claude Platform, a feature in research preview, the proxy terminates the inner TLS connection from Anthropic and has to open its key file. The proxy container runs as a non-root user. When the key's mode is `0600`, that process is refused access and the proxy exits.

One command changes the mode so the container can read the key:

```bash
chmod 644 data/tls.key
```

Note the two paths: the error shows `/data/tls.key`, while the command is run against `data/tls.key`. After the change, the brewery's developer brings the proxy back up.